Priya maintains a chat tool for her logistics company's support desk. The tool already connects to an internal server through MCP (Model Context Protocol), but the agents keep their best instructions in a shared spreadsheet and paste them in by hand, editing the order number each time.

What she needs is prompt support in her MCP client. An MCP prompt is a reusable set of user and assistant messages defined on the server. Prompt functionality gives the client two abilities: it can list every prompt the server makes available, and it can retrieve a particular prompt with variables interpolated into it. In a Python client these become two methods, `list_prompts` and `get_prompt`. The first replaces browsing the spreadsheet. The second replaces the manual editing, because the client passes its values in an arguments dictionary and gets finished messages back.